Token counting on the Claude API covers images and documents as well as tools, and a count can fail with an error tied to that content. On `POST /v1/messages/count_tokens`, two such errors share HTTP status 400 and are distinguished by the body's `error.details.error_code` field. The media code is `media_processing_failed`, and the document code is `document_text_limit_exceeded`.